Bill approval is not part of the month-end close in Anthropic's Small Business plugin. Approving a bill, or marking one ready to sync, is the job of the `ap-processor` skill, which has its own payment gate. The closing skill, month-end-prep, only reads account balances, bill status and card spend, and it counts reimbursements a single time because they overlap with Expensify. These limits apply to Ramp, a connector that is able to write.